# Account deletion in the Claude mobile apps: iOS and Android compared

Claude offers permanent account deletion in three places: on the web at claude.ai, in Claude for iOS, and in Claude for Android. Some users are an exception and have to ask Anthropic's support team to delete the account for them. This passage compares the two mobile apps, which reach the same result by different paths.

Both apps carry the same store name. The App Store lists Claude for iOS as Claude by Anthropic, and Google Play lists Claude for Android as Claude by Anthropic.

| Step | Claude for iOS | Claude for Android |
|---|---|---|
| 1 | Open the app and tap "Settings." | Open the app and tap the menu button in the upper left corner. |
| 2 | In the Account section, tap "Profile." | Tap your initials in the lower left corner. |
| 3 | Tap "Delete account." | Tap "Profile." |
| 4 | Confirm with "Delete." | Under Account Actions, tap "Delete Account." |
| 5 | (none) | Confirm with "I Understand." |

In each app the delete control is reached through "Profile." The iOS route takes four steps and begins in Settings, while the Android route takes five and begins at the menu button. The confirmation labels also differ: iOS asks for "Delete" and Android asks for "I Understand." Whichever app is used, the deletion is permanent and the account can't be restored afterward.